Speculative prompt caching on the Claude API is implemented with one small extra request. While the user types, the app sends the large context in a text block marked `"cache_control": {"type": "ephemeral"}` and sets `max_tokens` to 1. That call fills the cache, and the real request later reads the same context from it. In the Anthropic Python SDK, where `large_context` holds the text to cache:

```python
from anthropic import AsyncAnthropic

client = AsyncAnthropic()

initial_message = {
    "role": "user",
    "content": [
        {
            "type": "text",
            "text": large_context,
            "cache_control": {"type": "ephemeral"},
        }
    ],
}

await client.messages.create(
    model="claude-sonnet-5-5",
    system="You are an expert systems programmer helping analyze database internals.",
    max_tokens=1,
    messages=[initial_message],
)
```